**I archived the only workspace using our Claude API external key, but the key still shows as attached. Is that a bug?**

That is expected. The `attachment` field of an `ExternalKey` object has a `type` of `"attached"` or `"unattached"`, and it reports whether any workspace uses the config to encrypt its data. Live and archived workspaces both count, because an archived workspace's data remains encrypted under the config. Deleted workspaces are excluded from the count.

```json
{
  "attachment": {
    "type": "attached"
  }
}
```

The encryption path uses a config only while it is attached. A config marked `unattached` is inert and can be deleted.